**Q: We're launching a high-traffic Claude agent next month. Should programmatic tool calling go in first, since it sounds the most powerful?**

The suggested rollout on Claude Platform puts it fourth. Prompt caching on tool definitions comes first, then tool search, then context editing.

Programmatic tool calling, where Claude writes one script that Anthropic's code execution sandbox runs in place of several tool roundtrips, addresses a particular pattern. It suits chains of tool calls that can run as a single script. The cue to consider it is noticing repetitive chains of small calls that could run as one batch, such as an inventory agent that checks stock item by item and then totals the counts. Watch for that pattern in your agent's runs, and consider adding the feature when it shows up.